A customer describes a need in their own words, while a store's catalog has a vocabulary of its own. When the shopping agent in Anthropic's commerce-agents repository builds a search query, its instructions say to use the catalog's terms and drop the customer's phrasing. That direction appears under "Read the request and phrase the search" in the agent's `search-discovery` skill.